The container for a warehouse-robot reporting service has no Python, so its developer started a separate debug container to fetch and inspect the service's identity token. No token came back.

The token is a JWT-SVID, which Idira Secure Workload Access (SWA) issues and Workload Identity Federation exchanges for access to the Claude API. In SWA, a node group assigns a workload its SPIFFE ID. When a request comes from a debug container or host shell that the node group's policy doesn't match, SWA doesn't issue a JWT-SVID.

If Python can't run where the workload runs, the claims are available elsewhere. Make a test call to the Claude API from the workload, then open the **Authentication events** tab in the Claude Console and read the claims there.